**Agent rows and the agent map in VS Code's new look**

Agent rows in the new look of Claude Code in VS Code began naming both the agent and its task in version 2.1.334, released December 1, 2026. The agent map changed too: for each working agent it showed the latest step and folded the earlier ones. Once an agent had finished, its card showed its report.